If Claude Code can't fetch any web page and `/status` points to no HIPAA configuration or unloaded organization policy, check whether WebFetch was switched off by configuration. A settings file may list `WebFetch` among its `deny` rules; deleting that rule restores the tool, though you need to ask an administrator when the rule is in managed settings. The other possibility is a variable, which must be unset and followed by a new session: `CLAUDE_CODE_DISABLE_WEB_FETCH` with the value `1`.